A data engineer's nightly jobs report to Zoom Team Chat, and she wants colleagues to tell good news from bad at a glance. She would rather use an established palette than pick shades herself.

The message card reference in the partner-built Zoom plugin, part of Anthropic's knowledge-work-plugins repository, lists common values for `sidebar_color`, the hex property that colors the sidebar of a `section` component (a group of components in a message card):

- Success: `#10b981` (green)
- Error: `#ef4444` (red)
- Warning: `#f59e0b` (orange)
- Info: `#3b82f6` (blue)

A finished job gets green, a failed one red, a slow one orange, and a routine notice blue. A failure message looks like this:

```javascript
{
  "type": "section",
  "sidebar_color": "#ef4444",
  "sections": [
    { "type": "message", "text": "Database connection failed" }
  ]
}
```